A game developer named Tomás wrote two helpers that put suggested text into the box where he types to Claude Code. After he gets them running together, Claude Code shows an error that lists both helpers by name.

His helpers are Claude Code mods, and putting text into the prompt box is a fill. The error contains this wording:

```
dispatches in a row for fills by <mods>
```

The `<mods>` part lists the mods responsible. The fix lies in their code: change the named mods so that they fill the prompt box at most eight times in a row. Tomás goes through the fill logic in each listed mod and edits it so that a run of consecutive fills stops at eight or fewer.